Linux desktop users of Claude Code got the desktop command in both of its forms on December 3, 2026, with version 2.1.335. Running `claude --version` shows which version is installed. In a session the command is written `/desktop`, while from the shell it is the flag form, `claude --desktop`.